**Q: Single sign-on was set up for our Claude for Government tenant yesterday, yet my audit feed shows nothing about it. I made the key in our organization's admin portal. What am I missing?**

The key's origin explains it. The Claude for Government Compliance API returns tenant event types, such as `tenant.sso_configured`, `tenant.admin_added`, and `tenant.config_set`, only to keys created in the tenant admin portal. A key from an organization admin portal sees that one organization's events, no matter who holds it. Only tenant administrators can open the tenant admin portal, so ask one of them to create a key under **Settings > Admin API keys** with **Compliance activity feed** selected. If the portal shows **Settings > Compliance API keys** instead, the new key needs just a name.